**Old reminders that cost zero input tokens**

A long agent conversation on the Claude API can hold many past copies of a per-turn reminder without those copies raising the input tokens in the response's usage or in a token count. Tokens are tallied for what renders, and a copy with a user message somewhere after it renders nothing. Such a copy is a cleared turn-scoped system message: a `role: "system"` message sent with `clear_at: "next_user_message"` and the beta header `mid-conversation-system-clear-at-2026-08-21`.